An energy utility's cluster gives its services addresses in `100.64.12.0/22`. The team's meter-data server lives there, and Claude's connection to it is rejected, while servers at `10.x` addresses work.

The MCP tunnel stack in Claude Enterprise connects to MCP servers through `mcp-proxy`, which connects only to addresses in `upstream.allowed_ips`. The team adds the narrowest covering range, alongside the private ranges still in use, because the list replaces the defaults:

```yaml
upstream:
  allowed_ips:
    - 10.0.0.0/8
    - 100.64.12.0/22   # example: a cluster Service range outside RFC 1918
```

Placement depends on the deployment. On Helm, the lines are indented under `gateway.config` in `values.yaml`. On Docker Compose, they sit at the top level of `config/mcp-proxy.yaml`. If an `upstream` key already exists, the lines are merged into it without adding a second one. The last step is to apply the change.